**Q: Our nightly cleanup job resets Claude workspaces to organization defaults. Must it check that an override exists before removing it?**

That check isn't needed, because clearing a limiter type that has no override changes nothing. In the Rate Limits API, you clear by sending `null` as the `value` (`None` in Python). The stored override for that limiter type is removed, and the workspace goes back to inheriting the organization's value:

```python
import anthropic

client = anthropic.Anthropic()

client.organization.workspaces.rate_limits.update(
    "rlt_016qriyigbdebqkzhMujdHkX",
    workspace_id="wrkspc_01JwQvzr7rXLA5AGx3HKfFUJ",
    limits=[{"type": "requests_per_minute", "value": None}],
)
```

Don't send `0` for this, since zero is a valid integer and would be stored as an override. Omitting a type doesn't clear it either, because unnamed types keep their current values.